**Replacing the last result when ending an async call**

Replacing the last result is the step to take when an application ends an async tool call on the Claude API and no response from Claude comes after that call's latest result in `messages`. The `failed` result takes the old block's place, and no second result is added. When the old block is a progress update (a later result with `"status": "running"`), its output has to be copied into the `failed` result or it disappears. If Claude did respond, the `failed` result is just added.